**Getting notified when an MCP resource is updated**

For resource update notifications to arrive, a Model Context Protocol (MCP) client on version `2026-07-28` has to open a stream and supply the URIs of the resources it wants to follow. The server first confirms with `notifications/subscriptions/acknowledged`. After that it sends `notifications/*` messages over the stream, labeled with a `subscriptionId`. The opening request, which lists subscriptions like `resourceSubscriptions` and `toolsListChanged`, is `subscriptions/listen`.